Dremio's Model Context Protocol (MCP) server lets AI agents interact with data exactly as users do in Dremio, according to the Dremio Cloud listing in the Claude marketplace. The listing names three things that agents respect: fine-grained access controls, row- and column-level security, and shared business definitions. Dremio states that the server ensures agents "see only what they're authorized to see."